**Where to send a request for a new Managed Agents agent on Bedrock**

A new Claude Managed Agents agent on Amazon Bedrock comes from a POST to the Bedrock host for your AWS Region, at the path `/anthropic/v1/agents`. A sample curl call declares JSON content, sets the version to `2026-10-21` and names the beta `managed-agents-2026-04-01`. These are its opening lines, before the signing options and the body:

```bash
curl https://bedrock.$AWS_REGION.amazonaws.com/anthropic/v1/agents \
    -H 'Content-Type: application/json' \
    -H 'anthropic-version: 2026-10-21' \
    -H 'anthropic-beta: managed-agents-2026-04-01'
```

The operation reached this way is Create Agent.